**How to set up a C# MCP server project and get it running over stdio**

The Model Context Protocol (MCP) quickstart builds a weather server that a host such as Claude for Desktop can connect to. These steps take the C# version from an empty folder to a server with standard I/O (STDIO) transport.

1. Confirm the toolchain. The C# quickstart needs the .NET 10 SDK or higher, and `dotnet` can be downloaded from the official Microsoft .NET website. Check the installation:

```bash
dotnet --version
```

2. Create a console project. These three commands are identical on macOS, Linux and Windows:

```bash
mkdir weather
cd weather
dotnet new console
```

The Visual Studio project wizard is another way to create the application. Once it exists, open it in an IDE such as Visual Studio or Rider.

3. Add two NuGet packages. The first is the Model Context Protocol SDK and the second is .NET Hosting:

```bash
dotnet add package ModelContextProtocol
dotnet add package Microsoft.Extensions.Hosting
```

4. Replace the contents of `Program.cs`. The core pattern creates a host builder, registers the MCP server, builds the app and runs it:

```csharp
using Microsoft.Extensions.DependencyInjection;
using Microsoft.Extensions.Hosting;
using ModelContextProtocol;

var builder = Host.CreateEmptyApplicationBuilder(settings: null);

builder.Services.AddMcpServer()
    .WithStdioServerTransport()
    .WithToolsFromAssembly();

var app = builder.Build();

await app.RunAsync();
```

The result is a basic console application that uses the SDK to act as an MCP server over standard I/O. The weather tools, meaning the functions that the LLM can call with user approval, are written next in their own class.